**Simulating a slow process in a Claude Code mod test**

A build engineer's Claude Code mod, plugin code whose hooks handle events, starts the linter through `$.process.run` and shows a notice if it is slow. To see the notice, he has been pointing the linter at a huge folder.

The mock clock in `claude-code/testing`, a clock moved only by the test, can delay a stub, which is a function that answers a call in Claude Code's place. With `await clock.sleep(2000)` inside it, the stub answers only once the test has advanced that far:

```typescript
const clock = mock.clock(on)
on('process.run', async ($, e) => {
  await clock.sleep(2000)
  return { value: { exitCode: 0, stdout: 'clean', stderr: '' } }
})
```

The test moves time with `clock.advance`, so it can check the notice while the answer is still pending. The same technique simulates a slow model.